**Should Anthropic's client ID be typed into Claude's add-key form?**

Azure setup for customer-managed encryption keys (CMEK) uses the client ID `8635ae1a-3e5d-44e8-a4ed-e0f614466f87` to create Anthropic's service principal, so pasting it into Claude might look natural. Don't. On Claude Platform and Claude Enterprise alike, the person adding an Azure Key Vault key supplies only the address of the vault, the name of the key and the tenant's ID, under **Vault URI**, **Key name** and **Tenant ID**, and leaves **Client ID** empty.